**Asked by an experienced integrator:** For each idle stop reason, does my stream reader continue or quit?

**Answer:** For Claude Managed Agents (beta) sessions with workflow runs, a simple loop decides like this:

| Event | Action |
| --- | --- |
| Idle, `requires_action` | Keep reading |
| Idle, `end_turn`, a run still open | Keep reading |
| Idle, `end_turn`, no run open | Exit, unless your own request such as an interrupt caused it |
| `session.status_terminated` | Exit |
| Idle, any other reason | Handle it in your own code |

The last row includes `budget_reached`, `retries_exhausted` and `refusal`. Be careful with `retries_exhausted`. If a run ended with its result unread, the server starts a new turn by itself, and a loop that exits there stops following just before that turn.